A program manager comparing stamping offers sees that one vendor charges for a die and another never mentions one. She wants to know whether the second vendor's die is free, folded into the part price or simply unaddressed.

The supplier bid record in the claude-for-manufacturing plugin's supplier-bid contract separates these cases. The `tooling_price` field holds one-time tooling or NRE (non-recurring engineering) as stated. It is `0` only when the supplier wrote that none is needed, and then `tooling_note` quotes that statement. The `tooling_in_unit_price` field is true when the supplier folded tooling into the piece price and null when the bid does not say. The `tooling_ownership` field records who owns the tooling at the end, as stated.

The silent vendor wrote none of this, so its record shows nulls in those fields, and the die is not recorded as free.